**Q: I thought prompt caching was only about messages. Why did inserting the wait tool on turn six of my Claude conversation cause a cache miss?**

Changes to `tools` affect the cache too. The wait tool, which Claude calls to wait on a running async tool call, is an entry in `tools`. Adding it on turn six changed `tools`, and on the Claude Messages API that change invalidates the prompt cache.

Declare the wait tool on the first request, even when the first slow call is many turns away. A late addition has a second cost if you use preserved thinking: adding or editing the wait tool entry can fail the prefix check, with an outcome that depends on the model.